Aiko is writing her own parser for text that arrives piece by piece from the Claude API. Her validator checks each event for top-level `type` and `text` as the required fields, and the text never turns up where she looks. The event she is handling is `content_block_delta`, which carries an increment of a streamed content block. According to a reference answer in the evaluation set of the Claude Cookbook guide "Retrieval augmented generation" (July 2, 2024), its two required fields for text are `index` and `delta`. The `type` and `text` values sit one level down, inside `delta`. Aiko should require `index` and `delta`, then read the text from within `delta`. In the guide's recorded run, the Claude 3.5 Sonnet judge failed an answer that named `type` and `text` as the required fields.